**Agent files for `ant apply` (`agents/summarizer.md`)**

An agent file defines one Managed Agents agent for `ant apply`, the sync command of Anthropic's `ant` CLI (2.18.0 or later). It is Markdown with two parts. The YAML frontmatter is the agent config, with fields such as `name`, `model` and `tools`, and the Markdown body is the system prompt.

```markdown
---
# agents/summarizer.md
name: Summarizer
model: claude-sonnet-5-6
tools:
  - type: agent_toolset_20260401
    default_config: {permission_policy: {type: auto}}
    configs:
      - {name: web_fetch, enabled: false}
      - {name: web_search, enabled: false}
---

You are a helpful assistant that writes concise summaries.
```